# Waiting for an MCP task instead of backgrounding it in Claude Code

Someone who wants Claude Code to stay inside a tool call until an MCP server's task completes can set the environment variable `CLAUDE_CODE_DISABLE_MCP_TASK_BACKGROUND`. Without it, a tool call that the server runs as a task goes to the background immediately, and Claude hears the result when the work is done. Both the background handling of MCP tasks in the terminal and the variable that switches to waiting arrived in Claude Code 2.1.319 on November 6, 2026.